**Q: I want to compare what analysts expect from a company with what it actually reported. Which tools in the LSEG Financial Analytics Plugin would give me each side?**

Expectations come from `qa_ibes_consensus` on LSEG's LFA MCP Server. It returns forward-looking IBES analyst consensus estimates for EPS, revenue, EBITDA and DPS, along with the analyst count, the dispersion of estimates and the high/low ranges.

Reported results come from `qa_company_fundamentals`, which returns company financials in the form of income statement and balance sheet metrics. Its data is historical and organized by fiscal year. Both tools belong to the plugin's Quantitative Analytics category (`~~qa`).